**A note to a new teammate about waiting on Claude batches in Go**

Hi Mara,

You asked why our submit step prints an ID instead of Claude's answers. We use the Message Batches API through the Go SDK, and it is asynchronous. `client.Messages.Batches.New` gives back a batch object, not model output. Two of its fields matter to us: `ID`, which we pass to `Get` and later to `ResultsStreaming`, and `ProcessingStatus`, which reports where the batch stands.

Waiting means asking again until the status says the batch has ended:

```go
for {
    batch, err = client.Messages.Batches.Get(ctx, batch.ID, anthropic.MessageBatchGetParams{})
    if err != nil {
        log.Fatal(err)
    }
    if batch.ProcessingStatus == anthropic.MessageBatchProcessingStatusEnded {
        break
    }
    fmt.Println("processing:", batch.RequestCounts.Processing)
    time.Sleep(60 * time.Second)
}
```

Leave the empty `anthropic.MessageBatchGetParams{}` where it is. It looks removable, but every batch method expects a params struct after the ID, and `ResultsStreaming` likewise takes `anthropic.MessageBatchResultsParams{}`.

The `processing:` line uses `batch.RequestCounts.Processing`, which gives you something to watch while the loop sleeps for a minute between checks.

On patience: most batches are done within 1 hour, yet the maximum is 24 hours. Don't wrap this loop in a one-hour deadline and call anything slower a failure. If your process dies while waiting, a saved batch ID lets you resume polling.

The date to remember is 29 days after the batch was created. That is how long results stay available, and the clock does not restart when processing completes.